Every header value used by a museum audio-guide company's internal tools lives in one shared constants file. A developer adding the calls that hook up the team's Google Cloud bucket needs the exact string that opts those calls into the preview feature.

Those calls belong to Enterprise Frontier Safeguards (EFS), a beta whose customer-owned storage holds a workspace's Sealed Safety Data in a bucket that the customer owns. For the Admin API requests that set this up on Google Cloud Storage, the beta value is `efs-2026-10-01`:

```http
anthropic-beta: efs-2026-10-01
```

Its date differs from the version header that the cURL requests send, `anthropic-version: 2026-10-21`, so the file needs two separate entries. Raw HTTP requests send the beta header every time. The `ant` CLI and the SDKs add it on External Storage requests, but not on workspace requests that set `inference_data_privacy`.